The `anthropic-beta` header counts as a fixed setting on a Claude API message thread (beta): the set of betas sent on the create request must stay the same on every continue request, and adding or dropping one returns a 400 error with the code `thread_fingerprint_mismatch`. The other fixed fields follow the same rule. They are `model`, `tool_choice`, `thinking`, `context_management`, `output_config`, `mcp_servers` (except each server's authorization token), the `skills` in `container`, and the top-level `cache_control`. Repeat each one, with its original value, on every request.